**Failing over Claude Code traffic between providers**

An operator who wants Claude Code requests to fail over between providers, with models translated for each one, can get that from the self-hosted Claude apps gateway. Its destinations can be the Anthropic API, Microsoft Foundry, Google Cloud's Agent Platform, Claude Models on Google Cloud (Anthropic managed), Claude Platform on AWS, or Amazon Bedrock. Before configuring Claude Models on Google Cloud (Anthropic managed), Claude Platform on AWS, or Amazon Bedrock Mantle as an upstream provider, confirm that the gateway meets the version requirement for it.